**Before I write any code for an agent on the Claude API, what do I actually have to decide? It feels like a hundred small choices.**

Most of them fall under three decisions. The first is which primitives to use, meaning the building blocks you reach for, such as adaptive thinking, the effort parameter, or Anthropic-provided tools like bash and the text editor. The second is how to design the tool surface: the set of tools Claude can call and the shape of each, for example one broad bash tool versus dedicated tools with typed arguments. The third is how to manage context and cost over long runs, where each tool call round trip adds latency and tokens and its result lands in Claude's context.